**Worked example: recovering a full disk on Docker Compose (self-hosted Claude Managed Agents)**

An operator runs self-hosted Claude Managed Agents with Docker Compose on Linux. Requests that write data begin to return `529`. She runs `df -h` at once, because session volumes and the database share Docker's disk. It is full, which means PostgreSQL can stop within minutes and take reads down with it. Had there been room, she would have retried, since server load can explain the error too.

She lists volumes and picks one from a session that she no longer needs. Session volumes are named `<project>-ws-<session-id>`.

```bash
docker system df -v
docker ps --filter label=cma-server.session=<session-id>
```

The second command shows that session's container. She stops it with `docker stop`, which removes the container as well, and repeats this for a session that is filling the disk.

She wants to keep a few files. A copy through a container won't work on a full disk, so she takes the optional Linux route and writes straight to another disk:

```bash
(umask 077 && sudo tar \
  -C "$(docker volume inspect -f '{{.Mountpoint}}' <volume-name>)" \
  -cf - . > <file-on-another-disk>)
```

Next she deletes the volume, knowing that its files are gone for good:

```bash
docker volume rm <volume-name>
```

Her stack has no extra Compose files and no custom project name. From the Compose directory, she clears three variables that Compose would otherwise pass to the server for model calls, and restarts:

```bash
unset ANTHROPIC_BASE_URL ANTHROPIC_API_KEY ANTHROPIC_AUTH_TOKEN
docker compose restart postgres
docker compose up -d
```

An agent's command had filled the disk and could run again, so she interrupts that session immediately and then frees more space.